**Everything at my company already runs on IAM roles. I still assumed API keys were the standard for anything Claude-related, so is that what production should use on Claude Platform on AWS?**

For a setup like yours, SigV4 is the better fit. On Claude Platform on AWS, Signature Version 4 (SigV4) request signing is the primary method and the enterprise-native path, because it integrates with the AWS IAM policies, roles and auditing that you already have. API key authentication is supported too, but it is aimed at simpler integration paths such as local development and scripts. A reasonable split is to have production services sign requests through their IAM roles, while a developer who is trying out a prompt on a laptop uses an API key.